**Hooks from plugins that managed settings force on in Claude Code**

When managed settings force-enabled a plugin, that plugin's hooks were able to run under the managed-hooks-only setting starting with Claude Code 2.1.101, released on April 10, 2026. The condition was how the plugin had been enabled, namely by force from managed settings. The setting in question is named `allowManagedHooksOnly`.